**An inherited directory isn't dependable**

One script changes directory, and a `bash` call from a second script may start in that directory. It also may not, because a shell restart can come at any moment. Environment variables set by an earlier call are just as uncertain, so neither should be counted on. The cause is the single shell that a thread's scripts share in a cloud environment when Claude Managed Agents runs with async tools (beta).